To begin using tools such as Asana, Slack or Figma interactively in a Claude chat, a user first connects the apps. Anthropic calls these in-chat tools interactive connectors, or MCP Apps. According to its announcement dated January 26, 2026, the apps to connect are found under the "featured" section at claude.ai/directory.